**Q: Is there a way to pull a list of my organization's federation rules into Terraform?**

Yes. The Anthropic Terraform provider has a data source called `anthropic_federation_rules`. A federation rule accepts tokens from an issuer and governs the access tokens minted in exchange for them. The data source returns the rules in `items`, a read-only list of attribute objects.

```hcl
data "anthropic_federation_rules" "all" {}

output "rules" {
  value = data.anthropic_federation_rules.all.items
}
```

`terraform init` installs the provider from the Terraform Registry for any configuration that uses `source = "anthropics/anthropic"`, which is the only official address. The provider is in public beta, and Anthropic warns that breaking changes may require updates to your configuration.